A freelance translator wants one glanceable panel on her phone that draws on both her calendar app and her separate task app. She has connected both to Claude and asks whether a single panel can read from the two.

A single Claude Home Screen widget cannot. According to Anthropic's December 14, 2026 announcement of the beta, each widget can use one app that the user has connected to Claude, or websites that the user approves. She has to decide which of the two apps the widget will use.

She should also expect a permission request. Some widgets need access to a user's apps or other information, so Claude usually asks for permission first. Once it has access, Claude can pull details from the connected app into the widget.